A few weeks into a trial of an AI research tool, a department chair wonders what behavior would show that her scientists have really adopted it.

Anthropic's Claude Science adoption roadmap says a strong signal that a pilot is working is when champions, the scientists leading the pilot, start saving their own skills. A skill here wraps something the lab already uses so that later sessions can draw on it. The roadmap gives two examples. A bioinformatician takes the lab's internal normalization pipeline and wraps it as a skill, so every future session inherits it. A group lead wraps the API of the lab's LIMS, its laboratory information management system.

According to the roadmap, those skills become the lab's catalog and can be shared across the organization. The chair can ask her champions which skills they have saved so far.